Knowing what to fix next and changing the AI safely are two jobs that Richpanel helpdesk users can do from Claude. The first is served by a ranking of the obstacles to a higher autonomous resolution rate, with sample conversations attached. The second works through a private draft, where the AI's instructions are edited and tested. Richpanel lists both as features of its Claude connector, Richpanel AI.